A site reliability engineer writes a script that compares each member's spending with their cap. It fails while parsing `"12050.5"` as a whole number, and on another day it shows a busy colleague as having spent nothing.

Both surprises come from `items.period_to_date_spend` in the `anthropic_beta_effective_spend_limits` data source of the Anthropic Terraform provider (public beta). The attribute is the member's spend so far in the current period, given as a non-negative decimal string in the minor unit of `currency` (cents for USD).

Metered usage is not rounded to whole cents, so the value may carry fractional minor units up to three decimal places, and the script has to parse decimals. The attribute also reads as `"0"` when the spend reading is temporarily unavailable, so a zero does not prove that nothing was spent.